Check 2, the overlap check of the tres-rollup-review skill in the TRES Finance plugin for Claude Code, looks for another Active or Pending rollup rule, or another candidate, that could claim some of the same sub-transactions. The other rule must share `internalAccountId` + `assetId` + `platform` + `balanceFactor`, have intersecting dates, and have non-disjoint filters. The check is informational only. An overlap is surfaced as a note with the other rule's name and id and up to 3 example transaction hashes, and overlap alone never leads to a DROP or a forced split.